**EFS is beta, so every setup method lives under `client.beta`, right?**

Not all of them. Enterprise Frontier Safeguards (EFS) for Claude models on Google Cloud is in beta, but in the Python SDK you register your Cloud KMS key with `client.organization.external_keys.create`. Saving and reading storage settings use the beta methods `client.beta.organization.providers.google.projects.data_controls.update` and `.retrieve`. The ID that registration returns, which starts with `ekey_`, goes into `cmek` under each region the key serves:

```python
client = anthropic.Anthropic()

key = client.organization.external_keys.create(
    display_name="efs-google-cloud-us",
    provider_config={
        "type": "gcp",
        "key_name": "projects/KEY_PROJECT_ID/locations/LOCATION/keyRings/KEY_RING/cryptoKeys/KEY",
    },
)

client.beta.organization.providers.google.projects.data_controls.update(
    "123456789012",
    cmek={"type": "enabled", "external_key_ids": {"us": key.id}},
    storage={
        "type": "enabled",
        "buckets": {
            "us": {
                "project_number": "BUCKET_PROJECT_NUMBER",
                "bucket_name": "YOUR_BUCKET_US",
            },
        },
    },
)
```

Grant the EFS key service access to the key before registering it, and run both calls with admin access rather than a Console Admin API key.